Moving a Messages API workload from one Claude platform to another doesn't remove the ability to intercept its requests and responses in the Anthropic SDK. That hook, SDK middleware, is marked Available (not Beta) for the Messages API on Microsoft Foundry, on both Amazon Bedrock and Amazon Bedrock (bedrock-runtime), on Claude Platform on AWS, on the Anthropic managed and Google managed versions of Claude Models on Google Cloud, and on the Claude API itself. Every one of those platforms lists it for all models. The Beta status belongs to a different API, Managed Agents.